Storage that the customer owns is where a workspace's Sealed Safety Data goes under one Claude Platform option, and that option still qualifies as zero data retention (ZDR). It also lets the workspace have a customer-managed encryption key (CMEK) attached, which a workspace on legacy zero data retention (Legacy ZDR) can't have. The option is Enterprise Frontier Safeguards (EFS), and it is currently in beta.